**Where the region goes when updating a telemetry destination on AWS**

A request that edits an OpenTelemetry destination through Claude Platform on AWS names its AWS region in the hostname, between `aws-external-anthropic` and `api.aws`. After the host comes `/v1/organizations/telemetry_destinations/` and then the `tdst_...` ID of the destination being changed. With shell variables for the region and the ID, the address reads:

```
https://aws-external-anthropic.$AWS_REGION.api.aws/v1/organizations/telemetry_destinations/$DESTINATION_ID
```

That address is the AWS form of the Claude API's Update a Telemetry Destination endpoint, and it takes a POST.